**I'm putting together a report for our admins and would love numbers on connectors and plugins. Does the Anthropic Python SDK have one call for both, or do I fetch them separately?**

They are two separate calls, each with its own endpoint and item type:

```python
connectors = client.organization.analytics.connectors.list()
plugins = client.organization.analytics.plugins.list()
```

The connector method issues GET /v1/organizations/analytics/connectors and gives back `SyncPageCursor[AnalyticsConnectorActivity]`. For plugins, the request is GET /v1/organizations/analytics/plugins and the result is `SyncPageCursor[AnalyticsPluginActivity]`. Both are declared as `list(**params)` and both return cursor-paginated results. Watch the accessor for plugins: `client.organization.analytics.plugins.list` returns activity records, whereas `client.organization.plugins.list` returns the organization's `Plugin` objects themselves.